A gcloud application-default access token, placed in the `Authorization` header, authenticates the removal of an external key config when the URL includes the Google Cloud project as `$ANTHROPIC_GOOGLE_CLOUD_PROJECT`. The request is refused if a workspace still references that config. This command is how Delete External Key, a beta organization endpoint of the Claude API, runs on Google Cloud (Anthropic managed).

```bash
curl https://claude.googleapis.com/v1/projects/$ANTHROPIC_GOOGLE_CLOUD_PROJECT/locations/global/claudeOrganization/invoke/v1/organizations/external_keys/$EXTERNAL_KEY_ID -X DELETE -H 'anthropic-version: 2026-10-21' -H "Authorization: Bearer $(gcloud auth application-default print-access-token)"
```